**Not every row belongs to a person**

A developer at an architecture firm is writing typed models for a Claude spending report. Her first draft assumes that every row has an email address to notify.

List Effective Spend Limits (`GET /v1/organizations/spend_limits/effective`) in the Claude API defines two shapes for a row's `actor`, told apart by `type`. A `user_actor` is a user within the organization and has `user_id`, `name`, `email_address` and `deleted`. A `scoped_api_key_actor` is a scoped Admin API key acting on behalf of the organization; it has `scoped_api_key_id` and none of the user fields.

```python
actor = row["actor"]
if actor["type"] == "user_actor":
    key = actor["user_id"]
elif actor["type"] == "scoped_api_key_actor":
    key = actor["scoped_api_key_id"]
```

Branching on `type` in this Python snippet handles both. The endpoint is limited to Claude Enterprise organizations and does not serve Claude Console organizations.